# Decision Guide: From Symptom to Cause in Zoom Team Chat Integrations

This guide follows the advice of the Team Chat 5-Minute Preflight Runbook, part of the partner-built Zoom plugin in anthropics/knowledge-work-plugins. Match the symptom, then check what the runbook names.

**The bot token request returns 404.** Two checks apply, in a fixed order. Look at the token URL (`/oauth/token`) first, and then at the proxy path.

**Every channel API returns 404.** The runbook reads this as a route mismatch, in which an old UI is talking to a backend that has new routes.

**The user OAuth callback comes back without a token.** Concentrate on how the `state` value is validated in the callback and on the persistence path, meaning the route by which the token is stored for the UI.

**OAuth completes, but sending messages fails.** The listed causes are wrong scopes or an app type mismatch. The runbook distinguishes a user type (Team Chat API) from a bot type (Chatbot API).

**A call works with curl and fails in the browser.** Here the runbook blames a blocked client or old JavaScript held in cache.

**The browser reports `ERR_BLOCKED_BY_CLIENT`.** This error usually, in the runbook's wording, means interference from an extension, an ad blocker or a privacy filter. Three checks are suggested: repeat the test in Incognito, disable blockers for the host temporarily, and validate with curl first.